`error.type` and `error.message` are the nested fields of a Claude API error body that describe the failure. The first holds the specific error type and the second holds the explanation. Around them, the outer `type` is simply `"error"`, and `request_id` sits at the top level with an identifier.

```json
{
  "type": "error",
  "error": {
    "type": "invalid_request_error",
    "message": "max_tokens: Field required"
  },
  "request_id": "req_011CSHoEeqs5C35K2UUqR7Fy"
}
```